# Field names and required values: a reference card for SDK users

Developers who create environment variable credentials against a self-hosted Claude Managed Agents server meet three fields that the server validates. Such a credential lets an agent's commands call a service while the sandbox holds only a placeholder, and the egress gateway (`cma-egress`) supplies the secret.

| JSON name | Java, PHP | C#, Go | What the server demands |
|---|---|---|---|
| `networking` | `networking` | `Networking` | Type `limited` |
| `allowed_hosts` | `allowedHosts` | `AllowedHosts` | Every host also appears in `egress.allowed_hostnames` |
| `injection_location` | `injectionLocation` | `InjectionLocation` | `{"header": true}` in JSON, never omitted |

The first two rows form one rule and the third row forms another. They are two of the rules that a self-hosted server adds, not the complete set. A request that violates any rule is refused with a `400` error, and the error names the field at fault.

**Why `{"header": true}` fits the gateway.** Request headers are the only place where the gateway writes a real value. URLs and request bodies are left alone, so a service that takes its key as a query parameter or a body field never receives the secret. `Authorization` is the one header swapped by default.

**Creating the credential.** The procedure is the one in the hosted guide to adding a credential. A reader of the hosted guides will come across a statement that these credentials aren't supported with self-hosted sandboxes. That sentence describes the hosted service and does not apply to a self-hosted server. The real precondition is the gateway: it is off by default, and the server accepts environment variable credentials only once it is on.